**Briefing: Writing, Submitting and Approval in Hermoso SEO & AI Search**

*Subject.* Hermoso SEO & AI Search is a plugin in the Claude marketplace. Its stated purpose is to get a website found in search engines and named in AI answers, with the work done from Claude. This briefing covers what the plugin produces, where it sends pages and what control the user keeps. All capabilities below are claims made in the plugin's marketplace listing.

*What it produces.* The listing credits the plugin with writing llms.txt and structured data. Keyword research is also included, as is the writing of briefs and blog posts. Those briefs and posts can then be published by the plugin, but the listing makes publication conditional on the user's approval.

*Where it submits pages.* Three destinations are named for page submission: Google, Bing and IndexNow.

*What the user controls.* The listing states its approval rule in one sentence: "Every publish and change is previewed and runs only after you approve it." Two steps therefore come before a publish or a change takes effect. The action is first shown as a preview, and it then waits for the user's approval. The wording covers changes as well as publishes, so the rule is broader than the publication of blog posts alone. A blog post that the plugin has written, for example, is previewed and stays unpublished until the user approves it.